An operations engineer at a logistics company has been asked how much traffic the dispatch team's workspace is allowed to send to Claude. She would rather read the answer from a script than ask colleagues. The Claude API's beta organization endpoints include List Workspace Rate Limits, which lists the rate limits of a single workspace. It is a GET request, and the workspace is identified in the path:

```
GET /v1/organizations/workspaces/{workspace_id}/rate_limits
```

She replaces `{workspace_id}` with the ID of the dispatch team's workspace. If she later needs to change a limit rather than read it, that job belongs to a different beta endpoint, Set Workspace Rate Limits, which is a POST request that also takes a `rate_limit_id` in its path.